**Context compaction in Managed Agents sessions**

Context compaction is a built-in feature of Claude Managed Agents sessions. When a session approaches its maximum context, the API condenses the session's history so that the interaction can continue. The condensing is automatic: the API performs it when the limit gets close. Compaction is one of three built-in session features, together with prompt caching and extended thinking.